**Keys found where they shouldn't be**

On call one night, Farida discovers the private keys for Claude's link to her company's internal tools sitting in a shared folder.

For MCP Tunnels (private beta), which connects Claude to MCP servers in a private network, suspected compromise of tunnel credentials, TLS keys or another part of the system has a set response:

1. Stop the deployment immediately with `helm uninstall` or `docker compose down --timeout 0`.
2. Remove the MCP servers from Claude under Organization Settings → Connectors.
3. Archive the tunnel via the API, using a fresh API token that is revoked afterwards.
4. Contact Anthropic so they can investigate.
5. Re-provision a fresh tunnel and rotate OAuth tokens on the MCP servers.
6. Review logs before restoring service.

Step 3, with the tunnel's ID in `TUNNEL_ID`:

```shell
curl -X POST "https://api.anthropic.com/v1/tunnels/${TUNNEL_ID}/archive" \
  -H "Authorization: Bearer $API_TOKEN" \
  -H "anthropic-version: 2023-06-01" \
  -H "anthropic-beta: mcp-tunnels-2026-02-24"
```